**Which URL creates a user profile on Claude Platform on AWS?**

*We use Claude Platform on AWS. Do I still post to api.anthropic.com, and does the payload change?*

The host is different, and it includes your AWS region. On Claude Platform on AWS, Create User Profile, which registers one of your end customers, is a POST to:

```
https://aws-external-anthropic.$AWS_REGION.api.aws/v1/user_profiles
```

The path `/v1/user_profiles` is unchanged, and so is the JSON body: `name`, `metadata` and `external_user_details` work as they do on api.anthropic.com. You also send the same `anthropic-version: 2026-10-21` and `Content-Type: application/json` headers. Authentication is what else changes. The AWS request is signed with AWS SigV4 and carries an `anthropic-workspace-id` header, rather than passing an Anthropic API key as a bearer token.